**Prompt injection and Claude in Chrome**

Claude in Chrome is a browser extension through which Claude sees the current page and takes actions in it. It can click links, type, move between pages, and complete forms, all under the logins that the user already has. Anthropic says that the extension carries the same risks as any AI agent that acts in a browser, and that the chief one is prompt injection.

In a prompt injection attack, a malicious actor hides instructions in web content, such as a web page, an email, or a document. The user may not be able to see the instructions, yet they can redirect Claude toward actions that the user never intended.

Anthropic's announcement of August 12, 2026 described two safeguards. The first accompanies the "automatically approve" setting, under which Claude proceeds through a task without pausing for permission at every step. Ahead of anything consequential, like submitting a form, sending a message, or downloading a file, a separate check measures the action against the user's original request and blocks whatever doesn't match. The second safeguard is a direct question to the user: Claude still asks before certain irreversible or costly actions, like making a purchase or sharing personal data.

By Anthropic's account, these measures meaningfully reduce the risk but cannot eliminate it. The company calls prompt injection "a moving target" and says that it keeps hunting for new attacks and building what it learns into each model that it releases. Its recommendation to users is to begin on sites they trust.